**Listing one MCP server on a shared gateway**

When many MCP servers sit behind one gateway host, an administrator of Claude Desktop on 3P (third-party) often needs to allow or deny them individually. Typing only the gateway's host doesn't do that, since an address without a path matches everything on that host. To single out a plugin's remote MCP server, write out its full address, path included, in `allowedPluginMcpServers` or `deniedPluginMcpServers`, and repeat this for each server.